A GitHub token sent when creating a Claude Managed Agents deployment cannot be read back from the API. Private repositories require an `authorization_token` in the request to the beta endpoint `POST /v1/deployments`, but that credential is write-only and never appears in a response. The rest of the resource input is echoed: the repositories, uploaded files and memory stores attached to the deployment's sessions come back as `github_repository`, `file` and `memory_store` entries in the `resources` array of the returned deployment.